**Q: Anthropic's legal launch was only about tools for law firms and corporate counsel, right? Nothing for people who can't get a lawyer?**

A: That is mistaken. In the article "Claude for the legal industry," Anthropic announced that it was partnering with the Free Law Project, the Justice Technology Association and others working to put legal help within reach of people who can't currently access it. Those partnerships were announced together with the tools for legal teams, which were 20+ new MCP connectors linking Claude to legal software and 12 new practice-area plugins. The Free Law Project and the Justice Technology Association are the two partners named in that announcement, and the word "others" signals that the group is larger.